**Capacity planning: how many calls does a full member scan cost?**

Suppose a Claude Enterprise organization has 1,200 members and wants a dashboard of what each may spend and has spent. The data comes from `GET /v1/organizations/spend_limits/effective` in the Spend Limits API, called with an Enterprise Admin API key that holds the `read:spend_limits` scope. Each current member gets one row containing the effective spend limit, the `source` level of the scope hierarchy that produced it, and `period_to_date_spend`.

*Step 1: count pages.* A response holds up to `limit` rows and an opaque `next_page` cursor. The client sends that cursor back untouched as `page` and continues until `next_page` is `null`. At `limit=20`, 1,200 members take at least 60 requests.

*Step 2: compare with the allowance.* The organization gets 60 requests per minute, and all eight Spend Limits API endpoints draw from that one allowance. A scan finished inside one minute would use all of it, so an admin approving a request in the same minute could receive 429 Too Many Requests. Spreading the scan over several minutes leaves room for other callers.

*Step 3: ask for less when possible.* A team view that needs two people can filter for them, repeating the bracketed name per value:

```text
user_ids[]=user_01AbCdEfGh&user_ids[]=user_01JkLmNoPq
```

*Step 4: budget for restarts.* A cursor belongs to the filters that issued it. If `user_ids[]`, `period[]`, `status[]` or `actor_ids[]` changes midway and the old cursor is reused, the API answers 400 with "cursor does not match current query parameters". The sequence has to begin again at the first page, and those requests count too.